**Rollout plan: Claude Opus 5.6 in two phases for a Legacy ZDR organization**

This plan suits an organization that holds legacy zero data retention (Legacy ZDR), has an Anthropic account team, and isn't a platform offering Claude to its own customers.

**Phase 1: 30-day retention**

Legacy ZDR alone doesn't make an organization eligible to use Claude Opus 5.6 without retention, so work starts with retention on.

- On the Claude API, open `platform.claude.com/data-controls/retention`, select a workspace, choose **Standard data retention**, save, and accept the terms. The setting covers that workspace's requests to all models.
- Think before picking the default workspace. Some apps let people sign in with a Claude Console account and skip workspace selection, and their requests land there. Use a different workspace to keep those requests unretained, or if the Console says that the default's retention is managed at the organization level.
- Through a cloud provider, stay on 30-day retention unless Anthropic has confirmed eligibility there. That platform's documentation gives the enablement steps.
- If a Business Associate Agreement covers protected health information only under ZDR, don't send it through a 30-day workspace.

**Phase 2: zero data retention**

- Ask the account team to confirm eligibility. Platforms and cloud provider users do the same, and on Amazon Bedrock AWS can also confirm. An organization with no account team would instead apply in the Verification Portal, unless it already qualifies for Enterprise Frontier Safeguards.
- After the Anthropic account team confirms, internal use and non-promptable offerings need no further terms.
- Hold back any promptable offering until the Platform Zero Data Retention terms are accepted, unless previously signed terms cover the model.